The "Fast Routing Questions (Ask First)" list in the Zoom plugin's phone reference, "Forum-Derived Top Questions (Phone)", sets out what to learn before troubleshooting a Zoom Phone integration. Its first item is the integration surface: Smart Embed, the Phone REST API, webhooks, or URI launch through `zoomphonecall://` or `zoomphonesms://`. The second is the app and auth type, either Server-to-Server OAuth or user OAuth, along with who the token is acting as. The Zoom plugin is a partner-built Claude plugin in anthropics/knowledge-work-plugins.